**Protected actions in Claude in Chrome**

Protected actions are three kinds of steps for which Claude in Chrome (available on paid plans) still asks your explicit approval after you choose "Always allow actions on this site," the option that grants ongoing permission for a website. They are:

- Downloading a file
- Entering potentially sensitive information into a page
- Granting authorizations